`client.beta.sessions.create` in the Python SDK attaches a memory store to a Claude Managed Agents session through its `resources` argument. A memory store (public beta) is a set of text documents that persists across sessions. The entry needs `type`, set to `"memory_store"`, and `memory_store_id`, a `memstore_...` ID. The `access` and `instructions` fields are optional. Here `agent`, `environment` and `store` are objects created earlier.

```python
session = client.beta.sessions.create(
    agent=agent.id,
    environment_id=environment.id,
    resources=[
        {
            "type": "memory_store",
            "memory_store_id": store.id,
            "access": "read_write",
            "instructions": "User preferences and project context. Check before starting any task.",
        }
    ],
)
```